**The `resources` array in my Bedrock session list looks really sparse, just a couple of IDs. Is something missing?**

That's the expected shape for Managed Agents on Amazon Bedrock. In a List Sessions (Amazon Bedrock) response, which is a beta endpoint, each `resources` entry describes a memory store attached to the session with three fields only:

```json
{
  "id": "sesrsc_011CZkZB2nPq8yVxKdE4wQ1a",
  "memory_store_id": "memstore_01Wf3kQ8tZxB2mVr7HcJ4aNd",
  "type": "memory_store"
}
```

`id` identifies the resource and starts with `sesrsc_`. `memory_store_id` identifies the attached memory store and starts with `memstore_`. `type` is `"memory_store"`. The list shows no other kind of resource, so a session whose resources are all of other kinds has an empty array here. Retrieve the session to read every resource in full.